Memory store IAM actions control access to Claude Managed Agents memory stores on Claude Platform on AWS. The six store-level routes and the actions that authorize them are:

| IAM action | Route |
| --- | --- |
| `CreateMemoryStore` | `POST /v1/memory_stores` |
| `ListMemoryStores` | `GET /v1/memory_stores` |
| `GetMemoryStore` | `GET /v1/memory_stores/{id}` |
| `UpdateMemoryStore` | `POST /v1/memory_stores/{id}` |
| `ArchiveMemoryStore` | `POST /v1/memory_stores/{id}/archive` |
| `DeleteMemoryStore` | `DELETE /v1/memory_stores/{id}` |

Their IAM service prefix is `aws-external-anthropic`.